A frontend developer, Aiko, notices that Claude clicks through her app on localhost without asking anything, yet stops and waits when it needs a font provider's website, and stops again for a second site minutes later.

This is how site approval works in the Browser pane, the built-in browser of Claude Desktop's Code tab. Outside the Auto and Bypass permissions modes, a permission card appears before Claude uses an external site you haven't approved. The card has a **Deny** option and up to two of these allow options: **Allow once**, **Allow for this session** and **Always allow**.

Each site needs its own approval, which explains the second card. Local dev servers and project files don't need approval, so Aiko's localhost app never prompts. She picks **Deny** or an allow option on each card.